A travel startup runs an itinerary agent on the Claude API with `claude-opus-5-5`. The developer capped the length of the output and expected every booking task to stay under that number. One task searched flights, then hotels, then train times, and its total output went well past the cap.

The cause is the scope of `max_tokens`, which applies to each request. A tool loop is a single assistant turn: it starts with the user's question and ends when Claude gives its full response, however many requests that takes. Each user message carrying a `tool_result` continues the same turn in a new request, and `max_tokens` applies afresh to that request.

The parameter therefore does not bound the whole turn, with its thinking and tool calls. The developer should treat `max_tokens` as a per-request limit. For a target that covers the entire turn, Claude Platform offers a task budget.